**Q: I assumed Google Analytics by Markifact is read-only, so it can't alter my analytics setup. Correct?**

No, it can make changes too. According to its listing in the Claude marketplace, the Google Analytics by Markifact plugin manages four parts of a Google Analytics 4 (GA4) setup: key events, custom dimensions, audiences and property settings. The condition attached to this is user approval. In the listing's words, "Every change waits for your approval." An edit to an audience or a property setting, for example, is held until you approve it, and the same holds for a change to a key event or a custom dimension.